An agent built on the Anthropic C# SDK alone makes a Claude API call shortly after the back end has refreshed its customer's tokens and written the new one to the sandbox's credentials file. The call fails. The app should repeat it once, since the following request goes out with the new token. The TypeScript SDK on its own needs the same handling. The cause lies in how Linked billing (Claude Platform OAuth, in beta) treats a customer's previous access token: requests still using it are answered, within a few minutes of the refresh, with a `401`.